An operations engineer needs to pull a broken tool from his Model Context Protocol (MCP) server right now. A minute ago the server told clients that its tool list would stay good for five minutes, and he wonders whether he must wait out the remaining four.

He does not. In MCP proposal SEP-2549 (created 2026-04-09, Final), the time-to-live field `ttlMs` is a freshness estimate, not a guarantee. A server MAY change the underlying list before the time expires. One expectation comes with that freedom: if the server advertised `listChanged`, the capability announcing that it pushes change notifications, it SHOULD send the corresponding notification. For a tool list that is `notifications/tools/list_changed`. His server advertises `listChanged: true`, so he removes the tool and has the server send that notification. SEP-2549 records the design as accepted; the current MCP specification governs where it differs.